The board-minutes skill (corporate-legal plugin, Anthropic's claude-for-legal repository) treats the wording of resolutions as house style. It states, "The language is house style, not interchangeable." Claude is therefore to use the exact resolution language found in the seed minutes, the minutes from which the user's format was learned. The variants the skill names are "RESOLVED, THAT," "BE IT RESOLVED" and "RESOLVED" alone.